Loading a list of people into the Juniper Square CRM risks duplicates when some of them are already there as contacts. One skill in the Juniper Square plugin for Claude handles this by matching each row against existing contacts, whether the names arrive as a Preqin export, pasted table, spreadsheet, CSV or conference list. That skill is called contact-import.